A directory listed under `additionalDirectories` in `.claude/settings.json` can still be unreadable to Claude's file tools in Claude Code. The same happens with `.claude/settings.local.json` when git tracks that file or the folder isn't a git repository; its entries count only if git reports it as untracked. The cause is `permissions.blockReadsOutsideWorkingDirectories` (v2.1.257 or later), which disregards directories added solely in repository settings. It does honor `--add-dir`, `/add-dir`, and `additionalDirectories` in user or managed settings, so user settings are the place for directories you need kept readable.